**What exactly do I get from a minimal Claude Tag allow entry?**

*First week with this. Before I submit the body below, what will it permit?*

```json
{"match": {"hosts": ["api.example.com"]}, "action": {"type": "allow"}}
```

That entry covers less than many newcomers expect. When you add an allow entry to a Bundle through the Claude Tag API (in beta for Claude Enterprise organizations only), each omitted `match` field takes a default. The port becomes `443`, the methods become `GET`, `HEAD` and `OPTIONS`, and all paths are included. The entry doesn't match `POST`, `PUT`, `PATCH` or `DELETE` requests. To include them, name the ones you need, as in `"methods": ["GET", "POST", "PUT"]`, or send `"methods": null` so that the entry matches any method.